The 400 fallback credit error is what the Claude API returns when a Messages API request tries to redeem a fallback credit from a `limited` Claude Managed Agents sandbox (beta, header `managed-agents-2026-04-01`), except in best-effort mode. Its message includes this text:

```text
cannot be redeemed from a sandbox with restricted network access; retry without it
```

Two remedies exist: move the call out of the sandbox, or send the request again without the credit.